**How to keep extracted values from disappearing on Claude 5.5 and earlier**

This guide applies to structured outputs (schema-constrained JSON from Claude) on Claude Mythos Preview and models with a version number of 5.5 or lower.

**1. Know how output is written.** These models emit properties in schema order, required and optional alike. An optional property can be passed over, and once a later property is written there is no going back. Take a schema that lists optional `notes` first, followed by required `name` and `email`. If Claude opens with `name`, the result has no `notes`, even when the input contains some, and the request succeeds anyway.

**2. Make every property required and let absent values be `null`.**

```json
{
  "type": "object",
  "properties": {
    "notes": { "type": ["string", "null"] },
    "name": { "type": "string" },
    "email": { "type": "string" },
    "age": { "type": ["integer", "null"] }
  },
  "required": ["notes", "name", "email", "age"],
  "additionalProperties": false
}
```

**3. Express nullability in standard JSON Schema.** The type array above is standard. OpenAPI's `nullable` keyword isn't part of JSON Schema. Claude 5.5 and earlier models accept most such keywords, but later models return an error, so don't depend on them.

**4. Count the union types.** A union type is a parameter that uses `anyOf` or a type array. Every property that allows `null` is one, so this schema spends two. A request may hold 16 in total across all of its strict schemas. They are especially expensive because their compilation cost is exponential.

**5. Reorder whatever stays optional.** If some properties remain outside `required`, place them after the required ones. In the contact example, that means listing `name` and `email` first, then `notes` and `age`.